**`203.0.113.5/24` and `203.0.113.0/24` are different strings. Why does the Claude IP allowlist API call them duplicates?**

They describe the same network. The Admin API's IP allowlist endpoints (beta) normalize every range:

| Sent | Stored |
| --- | --- |
| `203.0.113.5/24` | `203.0.113.0/24` |
| `203.0.113.5` | `203.0.113.5/32` |
| `2001:DB8:0:0::/48` | `2001:db8::/48` |

Two entries for one network return 400 `ip_allowlist_duplicate_range`. The network is given in `ip_range` within `error.details`; keep a single entry for it and resend.

Normalization also affects comparisons. If you check a local copy against the stored list, convert your entries to the stored form first, or equivalent ranges will look like differences.